Between 590 and 1,744 Å² of binder surface is buried in the interface for 9 marketed or clinical proteins with a complex structure; counting all 15 references that have one lowers the minimum to 572 Å². On sequence hydrophobicity, measured as GRAVY (mean Kyte–Doolittle hydropathy), 16 marketed or clinical proteins fall between −0.77 and −0.11, while the full set of 24 reaches from −0.90 up to 0.04. Both sets of values are computed descriptors from the public reference panel in the binder-gauntlet back-tests page of Anthropic's anthropics/life-sciences repository.